**Code Review came back clean on my PR, so that means it compiled and the tests passed, yes?**

That conclusion doesn't follow. Code Review, Claude's reviewer for GitHub pull requests on Team and Enterprise plans, neither builds your code nor runs it. Its findings come from reading: several agents examine the diff along with the code around it, and a verification step then checks the candidate findings against the code. A clean result therefore isn't the outcome of a build or a test run. Code Review also uses AI and may miss bugs, security vulnerabilities, or other issues, so a review with no findings doesn't show that the code is error-free or secure.